# Decision guide: which metrics object answers the question

Rows from the Claude API's List User Activity endpoint (`GET /v1/organizations/analytics/users`, beta organization analytics) split activity by product. The endpoint serves Claude Enterprise organizations and requires a key with the `read:analytics` scope.

**How much does a member chat on claude.ai?** Use `chat_metrics`. Volume is in `message_count`, `thinking_message_count` and `distinct_conversation_count`. Feature adoption is in `connectors_used_count`, `distinct_connectors_used_count`, `distinct_skills_used_count`, `distinct_files_uploaded_count`, `distinct_artifacts_created_count`, `distinct_projects_created_count` and `distinct_projects_used_count`. Viewing of shared work is in `shared_conversations_viewed_count` and `distinct_shared_artifacts_viewed_count`.

**Which Office product sees the most use?** Use `office_metrics`, the Office Agent activity broken out into `excel`, `outlook`, `powerpoint` and `word`. All four carry the same six counters: `message_count`, `distinct_session_count`, `connectors_used_count`, `distinct_connectors_used_count`, `skills_used_count` and `distinct_skills_used_count`.

**Who is starting projects in Claude Design?** Use `design_metrics`, where `distinct_projects_created_count` and `distinct_projects_used_count` sit beside `distinct_session_count` and `message_count`.

**Who runs remote compute jobs in Claude Science?** Use `science_metrics`, which offers `remote_compute_job_count` along with `delegation_count`, `skills_used_count`, `distinct_session_count` and `message_count`.

**Who uses Claude Tag in Slack?** Use `claude_tag_metrics` and its `active_day_count` and `active_message_count`, with two cautions. Only people who have linked a Claude account are covered, and activity by unlinked Slack users shows only in the `/summaries` Claude Tag counts. The object is also omitted on deployments that do not offer Claude Tag reporting.